**Q: I do chargeback for our Claude Enterprise projects. Should I bill departments from `amount` or `list_amount`, and will it tie out to the invoice?**

Bill from `amount`. In a Usage and Cost Analytics API cost row (the project and project tag reports are in beta), `amount` reflects discounts but not credits, and it is the figure to use for charging departments. Don't count on it equaling your invoice, since the two might differ. The other field, `list_amount`, prices the usage at list rates. One more condition matters if your Enterprise plan is seat-based: usage covered by seats appears in neither figure. Both values are decimal strings in cents.